**Q: Claude Fable 5.2 vs Claude Fable 5 pricing? I assume the newer one costs more.**

It costs less. Claude Fable 5.2 (`claude-fable-5-2`) is cheaper than Claude Fable 5 (`claude-fable-5`) for input, output and prompt cache reads. All prices are in USD per million tokens:

| Token type | Claude Fable 5.2 | Claude Fable 5 |
|---|---|---|
| Input | $8 | $10 |
| Output | $40 | $50 |
| Prompt cache reads | $0.20 | $1 |

Input and output each drop by 20 percent, and a cache read on Claude Fable 5.2 costs one fifth of what it costs on Claude Fable 5. Cache read prices differ by model, so the $0.20 figure isn't a platform-wide rate. Re-baseline your actual cost after you migrate.